At a property management firm, Lucía has a Python function that looks up lease text. In her earlier prototype she kept a separate list of every function Claude could call, and she sometimes forgot to add new ones to it.

Version 1 of the MCP Python SDK (installed with `"mcp[cli]<2"`) makes that list unnecessary. To turn a function into a tool on a Model Context Protocol server, she places the `@mcp.tool` decorator above it and supplies a `name` and a `description`. The decorator registers the tool automatically.

```python
from mcp.server.fastmcp import FastMCP
from pydantic import Field

mcp = FastMCP("LeaseMCP", log_level="ERROR")
leases = {"L-1": "Twelve-month term."}

@mcp.tool(
    name="read_lease",
    description="Return the text of a lease as a string."
)
def read_lease(
    lease_id: str = Field(description="Id of the lease to read")
):
    return leases[lease_id]
```

The `FastMCP` import works on version 1 only, since version 2 renamed the class to `MCPServer`.